The operations team at a sports league's scheduling service wants to keep its connection pooler, PgBouncer, yet has to get out of transaction mode before upgrading self-hosted Claude Managed Agents to 0.20.0. PgBouncer's session mode fits: the pooler stays and only its mode changes.

After allowing 29 connections per server on Docker Compose or 58 on Kubernetes, in the database and any pool, the developer sets the mode in `pgbouncer.ini` or in the provider's settings:

```ini
pool_mode = session
```

Any override for the particular database or user needs the same change.

Reconnecting the servers comes next. If PgBouncer changes mode without a restart, some API requests fail, and sessions can stop answering for several minutes unless the servers are restarted. A self-run PgBouncer can be stopped with `SHUTDOWN` and started again; otherwise the servers need a restart right after the change. A quiet time suits the job, since requests can fail.